A transit authority is about to release a rider-help assistant whose fare tables, route notes and holiday schedules sit in separate files. The developer has proofread every file and considers the layout obvious, yet has never watched it answer a rider.

This assistant is built as an Agent Skill, a directory whose `SKILL.md` points to files that Claude reads on demand. Skill authors should test file access patterns: send real requests and verify that Claude can navigate the directory structure.

The developer submits questions that riders actually send, such as "Do buses run on New Year's Day?", and notes which files get opened. An unexpected reading order may mean an unintuitive structure. A missed reference may need a more explicit link. A file read repeatedly might belong in `SKILL.md`, and a file never opened may be unnecessary or poorly signaled.